**Q: I assumed `mcp-client-2026-09-15` works on every platform that serves Claude. Is that right, and what's the fallback if not?**

It isn't. That beta, which pins a remote server's tool list for the MCP connector, is on the Claude API and Claude Models on Google Cloud (Anthropic managed).

Elsewhere, set `thinking.block_binding.prefix_mismatch_behavior` to `"drop_block"`. The setting belongs to beta `thinking-binding-controls-2026-08-01`, so it applies where the platform offers that beta. It doesn't pin anything: it drops the thinking blocks affected by a change to the server's tools.

Both options address the same problem in multi-turn code. On Claude Opus 5.6, Claude Sonnet 5.6, Claude Fable 5.2 and Claude Mythos 5.2, a change to an MCP server's tools counts as a history edit, and the next request can return a 400.